Contact Relationship Tracker is an example in the UI State and Components Specification, a design spec for the email agent demo in anthropics/claude-agent-sdk-demos. Its TypeScript template uses the state ID `contact_tracker` and the initial state `{ contacts: {} }`. The listener `contact-tracker-listener.ts` updates the state on every email sent or received. Three components display it: `contact-timeline.tsx` for interaction history, `contact-heatmap.tsx` for frequency and `contact-network.tsx` for a graph of relationships. The actions are `add-contact-note.ts`, `set-followup-reminder.ts` and `update-contact-importance.ts`.